# Decision guide: make SSO optional in Claude, or remove it

Single sign-on (SSO) lets people log in to Claude through their company's Identity Provider (IdP), such as Okta or Google Workspace. It is available for Team plans, Enterprise plans and Claude Console organizations. An administrator who wants to step back from SSO has two options with very different consequences.

| | Turn off the requirement | Delete the connection |
|---|---|---|
| Control | **Require SSO for Claude** or **Require SSO for Console** toggle | "Delete connection" under **Danger zone** in "Manage SSO" |
| Result | SSO becomes optional for all users | SSO is fully disconnected |
| How users log in | "Continue with SSO" or "Continue with email" | An email login link |
| Reversible | It is a toggle | No, it can't be undone |

**Choose the toggle** when the goal is to stop forcing people through the IdP. Either requirement can be switched off at any time in the **Authentication** section of the **Organization and access** page. SSO stays connected, so anyone who prefers it can still pick "Continue with SSO," while others can use "Continue with email."

**Choose deletion** only when the organization wants SSO disconnected entirely. Plan for an interruption, because deleting the connection signs out everyone whose email address is on one of the organization's verified domains, the company email domains whose ownership it has proved. Those people get back in with an email login link.

The two options also have an order. An organization that decides on deletion still turns off both requirement toggles first if they are on, since people can otherwise be blocked from signing in until the change takes effect.